An intern at a funeral-flower delivery shop has a week to build a card-message helper. On Monday, `cargo run` printed Claude's first answer from his Rust SDK program. He now has five browser tabs open, covering models, features, client libraries, sign-in methods and request patterns, and no idea which deserves Tuesday.

The request patterns come first. After a first Claude API call, the recommended topic is the set of Messages API patterns, because they apply to every Claude integration, his included. They include multi-turn conversations, system prompts and stop reasons.

The other four tabs can wait until those basics are comfortable. At that point he can compare Claude models by capability and cost, browse capabilities such as tools and structured outputs, consult the client SDK reference documentation, and compare CLI sign-in, Workload Identity Federation, App Attest and API keys for authentication.